A member may share the same connector (MCP server) on the same Claude artifact again with a new set of approved calls. The Compliance API marks that case as `replaced`, and marks a new share as `created`, in the `action` field of the `claude_artifact_connector_share_created` activity. Parsers should fall back to `created` for values they don't know, since the list may grow; `unspecified` never actually appears. A Python example for one activity:

```python
action = activity["action"]
if action != "replaced":
    action = "created"
```